Ben copied a list of environment variables from a hosted Claude Code session and pasted all of it into his user settings, hoping his laptop would act identically. Several entries do nothing, and moving them to another settings file changes nothing either.

Claude Code ignores some variables in the `env` block of every settings file, whether user, project, local, or managed. One group is the identity variables that Claude Code's hosting environments own, such as `CLAUDE_CODE_REMOTE` and `CLAUDE_CODE_ACCOUNT_UUID`.

A second group is the pair that Claude Code exports itself. `CLAUDE_CODE_MESSAGING_SOCKET` is ignored on v2.1.224 or later, and `CLAUDE_CODE_MESSAGING_TOKEN` is ignored on v2.1.228 or later.

No choice of file makes these entries apply on those versions, so Ben deletes them from `~/.claude/settings.json` and keeps `env` for the variables that a settings file can set.